No key in the binary, no relay to operate, and charges that land in your own workspace: a Swift app gets that combination when each device proves itself and receives a short-lived token from Anthropic. Two conditions apply. Traffic has to target the Claude API at `api.anthropic.com`, and the app has to run on real hardware. In the beta Claude for Foundation Models package, which offers Claude through Apple's Foundation Models framework, this arrangement is App Attest authentication, selected with `.appAttest`.

```swift
let model = ClaudeLanguageModel(name: .opus5_5, auth: .appAttest(clientID: "clid_..."))
```